Riders message a bike-share support bot mostly to find a nearby dock and only occasionally to report a flat tire. The fleet vendor's hosted service has many other actions that the bot should never touch. The developer wants the common action described to Claude from the start, the rare one held back, and the rest off.

One `mcp_toolset` handles all three in the MCP connector, the beta Messages API feature for remote Model Context Protocol (MCP) servers. It combines an allowlist with per-tool configuration:

```json
{
  "type": "mcp_toolset",
  "mcp_server_name": "fleet-mcp",
  "default_config": { "enabled": false, "defer_loading": true },
  "configs": {
    "find_dock": { "enabled": true, "defer_loading": false },
    "report_damage": { "enabled": true }
  }
}
```

`find_dock` is enabled with `defer_loading: false`. `report_damage` is enabled and inherits `defer_loading: true`, so its description isn't sent to the model initially; that setting is used with the tool search tool. All remaining tools are disabled.